The operations manager of a small web agency has never configured anything about plugin code in Claude Code. He assumes that doing nothing means developers can't add any until he approves it.

The default is the opposite. Mods, which are plugins that run unsandboxed code inside Claude Code with the installing user's permissions, are on by default in Claude Code v2.1.286 and later. When an organization has no mod settings of its own, a user has two ways to get one running. The first is installing a plugin that contains a mod from any marketplace that the organization's plugin settings allow. The second is loading one from a directory with the `--plugin-dir` flag, for example `claude --plugin-dir ./first-mod`. To close both routes, the manager sets `allowManagedModsOnly` on the built-in guard in managed settings.